On Sofia's laptop, an Anthropic key is already set in the shell from an earlier project. She now starts a project that reaches Claude through Vertex, using the platform client for it in `anthropic-sdk-typescript`, and she wonders whether that key will travel along to the platform.

The rules the Claude SDKs share say it should not. A platform client, such as those in `packages/{aws,bedrock,foundry,google-cloud,vertex}-sdk`, never sends a first-party credential to the platform's host. The repository's CLAUDE.md file lists what counts as first-party: `ANTHROPIC_API_KEY`, `ANTHROPIC_AUTH_TOKEN`, and a profile.

For Sofia, this means the `ANTHROPIC_API_KEY` in her environment is not what the Vertex client sends to Vertex. For contributors, it is a constraint on the credential code: each platform client resolves credentials, and none of them may forward one of these three to the platform's host.